**Q: I set up a MessageDisplay hook to remove markdown in Claude Code. The replies look exactly as before and there's no error anywhere. Wouldn't it tell me if the script crashed?**

It wouldn't tell you in the session. When a MessageDisplay hook script fails, Claude Code displays the original text and notes the failure only in debug output. A broken hook therefore looks the same on screen as having no hook at all.

Check the debug output to see whether the script failed. One example of a cause is a Bash script that calls `jq` on a machine where `jq` is missing. A timeout also makes Claude Code show the original text, and the default timeout for this event is 10 seconds. Verbose mode shows the original text even when the hook works.